**Replacing OAuth tokens in a Managed Agents vault from Ruby**

Once an MCP server's OAuth tokens have been refreshed, the copy saved in a Claude Managed Agents vault can be rotated with a new access token, expiry and refresh token. Adding a credential puts `vault.id` first; changing one puts `credential.id` first and names the vault with `vault_id:`. The beta-namespace Ruby method for this change is `client.beta.vaults.credentials.update`.

```ruby
new_auth = {
  type: "mcp_oauth",
  access_token: "xoxp-new-...",
  expires_at: "2026-05-15T00:00:00Z",
  refresh: {refresh_token: "xoxe-1-new-..."}
}
client.beta.vaults.credentials.update(credential.id, vault_id: vault.id, auth: new_auth)
```